Switching from Claude Haiku 5.5 to a Claude 4.7 or later model does not bring token counts back to Claude Haiku 4.5 levels. Measured against Claude Haiku 4.5, all of these models count the same input text as about 30 percent more tokens, and the precise gap changes with the content. What they have in common explains it: the newer tokenizer, which all of them use to break text into tokens.